A developer at a ticketing company stores snapshots of Claude security control results and picks the newest by sorting timestamp strings. The method looks right until two times fall within the same second.

Times in a response from the Compliance API's Security posture results endpoint have either no fractional digits or six. That applies to fields such as `evaluated_at`, the time the controls were evaluated, which is RFC 3339 in UTC. Two valid forms can look like this:

```
2027-02-09T09:00:02Z
2027-02-09T09:00:02.417305Z
```

The first is the earlier instant, yet a character-by-character sort places it second, because `.` sorts before `Z`. A parser with a fixed pattern that demands six digits would also reject the first form. The code should parse each value into a time type that accepts both forms and then compare the values as times, not as strings.